**A project that runs for three weeks**

Every morning, Tomás pastes yesterday's progress into the prompt of his data-migration agent, which runs on the Claude API. The job will take three weeks, and the pasting is getting tedious.

When sessions span days or weeks, the memory tool is the context-management primitive worth trying first. It is structured note-taking: the agent writes to persistent external storage under `/memories`, so it can track progress across tasks and sessions without holding everything in active context. The agent can check `/memories` at the start of a session and save notes for later ones.

Tomás has two things to watch. Reading and writing notes adds tool-call overhead. Saved notes also go stale if facts change, for example when a table is renamed in week two. The choice is a hypothesis, so he should test it on his own agent.